# Lecture notes: why the agent is a separate object in Claude Managed Agents

**Starting point.** Claude Managed Agents (beta) could be imagined with a single call that carries both configuration and conversation. It has two objects instead. The Agent stores the model, system prompt, tools, MCP servers and skills. The Session is a run that references the Agent, sends events to the developer as a stream, and receives user messages and tool results in return. The reason for the split is versioning.

**Two rules.** First, every update that changes an agent creates a new version, and versions are immutable. Second, a session pins to a version at the moment it is created.

**Choosing the version.** The `agent` field of `POST /v1/sessions` decides what gets pinned.

| Form | Version used |
|---|---|
| `"agent_abc123"` (string shorthand) | the latest |
| `{type: "agent", id, version}` | the one named |

**Three consequences.**

1. *Safe iteration.* Suppose a data-cleaning session is halfway through its job when a developer rewords the prompt or adds a tool. The session is unaffected, because the edit went into a new version and the session holds its original one.
2. *Rollback.* If the reworded prompt gives worse results, the earlier version still exists unchanged, so the team can go back to it.
3. *A/B testing.* Some sessions can name the earlier version and others the newer one, and the two run side by side for comparison.

**The precondition.** All three rest on one agent object that is reused across runs. Code that calls `agents.create()` for every run produces separate agents instead of versions of the same agent, and then none of the three works.